A deputy general counsel is under pressure to start on a procurement complaint today. It is unclear whether the audit group or the legal department is really leading the inquiry. An associate suggests creating the files now and fixing the labels afterward.

The internal-investigation skill, part of the employment-legal plugin in Anthropic's claude-for-legal repository, sets the opposite order. If there is any doubt about whether privilege applies, the attorney should resolve it before investigation files are created. The skill gives its reason in one sentence: "Improperly labeled materials can create problems in discovery if privilege is later challenged."

The order matters because every file the skill creates carries a work-product header from the start, and that marking does not itself establish privilege. The deputy general counsel therefore settles who is directing the inquiry and whether privilege applies, and only then has the log created.